The before/after examples in Tribe AI's Brand Voice plugin state a key principle for internal communications: "Internal comms can be less polished, but voice attributes still apply". Voice attributes are brand traits such as Direct, Data-driven and Approachable. The principle is attached to the internal Slack message example in the brand-voice-enforcement skill, where the rewritten message has LOW formality yet still shows all three of those attributes.